A find-and-replace table sits at the end of a photography studio rental app's pipeline. It swaps words like "sublessor" for plainer ones after each contract summary comes back, and it keeps producing clumsy sentences.

The place to change style is the prompt sent through the Claude API. Anthropic's legal summarization example runs on Claude Opus 5.6 (`claude-opus-5-6`), and the wording of the prompt can steer Claude in three ways: how verbose the summary is, how much technical terminology it contains, and whether it treats the document at a high level or a low level.

The developer can drop the table and state the style up front, as in this Python prompt:

```python
prompt = f"""Summarize the following sublease agreement for a photographer
with no legal training. Keep it brief, use little technical terminology,
and stay at a high level.

Sublease agreement text:
{text}
"""
```

Asking for more detail and full legal terminology moves the summary the other way.